**Can I auto-resume after `tool_use_limit_reached_error`?**

*Our self-hosted Claude Managed Agents turns sometimes end with this error. I'd like the client to keep things going without a human.*

Yes. Sending a `user.message` to the session continues it, and your client can send one automatically.

If you automate this, set a session budget as well. Without one, the session can spend an unlimited amount. A Managed Agents budget's amount is in cents, so "500" is $5.

Look at the cause too. Either the primary thread made 500 tool-calling replies in a row with no worker or client answer between them, or the message begins with `This turn stopped because 5 model responses`. In the second case, request the work in smaller pieces.